Handing off a whole piece of work and getting a finished result back, the way one would with a capable colleague, is how delegation works in Claude Cowork. Where a chatbot is prompted turn by turn, here the user briefs Claude and lets it go off and work. The user still has four jobs along the way: writing the prompt, responding to Claude's clarifying questions, redirecting the work if it heads the wrong way, and checking the deliverable once it arrives.